**Same variable, different value, different outcome**

An IT lead at a game studio on Claude for Enterprise pushed `DISABLE_ERROR_REPORTING` set to `1` last month and nobody noticed. This week she changed it to `0`, and developers using API keys began seeing a prompt.

She is using an `env` block in Claude Code server-managed settings, where four privacy toggles are judged by value instead of by name: `CLAUDE_CODE_DISABLE_NONESSENTIAL_TRAFFIC`, `DISABLE_ERROR_REPORTING`, `DISABLE_TELEMETRY` and `DO_NOT_TRACK`. A truthy value like `1` or `true` can only switch tracking, reporting or other nonessential traffic off, so Claude Code applies it silently:

```json
{ "env": { "DISABLE_ERROR_REPORTING": "1" } }
```

Every other non-empty value, `0` included, brings up the security approval dialog in sessions where Claude Code asks users to approve delivered settings, such as API key sessions.